An IT administrator onboarding a new hire knows only the person's email address. She wants to look that person up in the company's task tool, and also confirm which account her own script is running as.

The Asana REST API handles both, per the asana-api skill's endpoint reference in anthropics/claude-tag-plugins. `GET /users/me` returns the authenticated user, and adding `opt_fields=name,email,workspaces.name` also returns the workspaces that user belongs to. `GET /users/{user_gid}` returns one user, and `user_gid` may be `me` or an email address, so she can skip finding the identifier first. To list everyone, `GET /users` works, but its `workspace` parameter is required; it also accepts `opt_fields`.

```
GET /users/me?opt_fields=name,email,workspaces.name
GET /users/newhire@example.com
GET /users?workspace=WORKSPACE_GID
```